**Twelve values plus ten values is too many**

Consider a Usage and Cost Analytics API request that filters on 12 values of one tag key and 10 values of another. It returns `400`, since together they make 22, and a single request may filter by no more than 20 tag values in total. Sending fewer values in each request avoids the error. Filtering by project tag is part of the beta that uses the `analytics-usage-cost-2026-08-24` header.